Aisha is building a shopping assistant on the Model Context Protocol (MCP) and needs to understand how sessions work between her client and server. She opened SEP-2575, "Make MCP Stateless," expecting the answer there, and found no rules for managing sessions.

That gap is deliberate. SEP-2575, created on 2025-06-18, focuses exclusively on removing the initialization handshake, MCP's mandatory opening exchange at the time, and on providing stateless alternatives for three things: version negotiation, discovery and capabilities. Session management, at both the transport level and the application level, is addressed separately by SEP-2322 and SEP-2567.

Aisha should read those two proposals for her session questions and use SEP-2575 when she wants to know how a client states its protocol version or learns what a server supports. SEP-2575 is Final and kept as a historical record, and the current MCP specification holds the authoritative requirements.